Searching the cluster for a scheduled renewal job, an amateur observatory's developer finds none, and the certificate for the telescope-booking server is aging. The MCP tunnel on Claude Platform (research preview) was installed with the Anthropic Helm chart without programmatic access (`setup.enabled: false`), a mode that deploys no CronJob.

Renewal is done by hand from the `mcp-tunnel/` directory kept after installation. The existing CA signs the new server certificate and must not be regenerated.

```bash
export TUNNEL_DOMAIN=YOUR_TUNNEL_DOMAIN_HERE
openssl req -new -key data/tls.key -out /tmp/server.csr \
  -subj "/CN=${TUNNEL_DOMAIN}"
openssl x509 -req -in /tmp/server.csr \
  -CA data/ca.crt -CAkey data/ca.key -CAcreateserial \
  -out data/tls.crt -days 90 -extfile data/tls.ext

kubectl -n mcp-tunnel create secret generic mcp-tunnel-cert \
  --from-file=tls.crt=data/tls.crt --from-file=tls.key=data/tls.key \
  --dry-run=client -o yaml | kubectl apply -f -
```

The last command re-applies the Secret, from whose mount the proxy hot-reloads the certificate.